**Stopping repeated approvals for an internal wiki**

Every Monday, Greta, an office manager, gives Claude a task that reads several pages of the company's internal wiki. She sits beside the laptop approving one step after another, because Claude Desktop on third-party (3P) asks before each built-in browser action on a site in the private network.

The **Allowed sites** list fits her routine. Greta opens **Settings > Desktop app** or **Settings > Code** and adds the wiki under **Allowed sites**, which stops these questions for that site.

The list applies in Code sessions and in tasks that aren't threads of a project with a project chat. If Greta moved this work into such a thread, the entry wouldn't help there. It also doesn't apply in a scheduled task's run. Finally, the option depends on her administrator: where `mcpPersistentAlwaysAllowEnabled` is `false`, users can't stop the questions this way.